**Reference: the iubenda plugin's tools, compared by verb**

The marketplace listing of the iubenda plugin for Claude, titled "iubenda: Privacy policy & cookie banner," shows 24 tool names. Each name begins with a verb, which sorts them into six groups.

| Verb | Count | Tool names |
|---|---|---|
| create | 5 | `create_site`, `create_privacy_cookie_policy`, `create_terms_conditions`, `create_cookie_solution`, `create_site_pcp_service` |
| delete | 5 | `delete_site`, `delete_privacy_cookie_policy`, `delete_terms_conditions`, `delete_cookie_solution`, `delete_site_pcp_service` |
| get | 9 | `get_site`, `get_user`, `get_pricing_package`, `get_privacy_cookie_policy`, `get_terms_conditions`, `get_cookie_solution`, `get_pcp_service`, `get_site_pcp_service`, `get_scan` |
| list | 3 | `list_sites`, `list_pcp_services`, `list_site_pcp_services` |
| start | 1 | `start_scan` |
| update | 1 | `update_cookie_solution` |

The create and delete groups mirror each other exactly. Every one of the five create tools has a delete tool with the same ending, so `create_terms_conditions` pairs with `delete_terms_conditions`, and the same holds for the other four.

Retrieval tools, which start with `get_`, form the largest group. Five of them share an ending with a create and delete pair. The other four, `get_user`, `get_pricing_package`, `get_pcp_service` and `get_scan`, have no create or delete counterpart among the listed names.

Scanning is split across two verbs: `start_scan` and `get_scan` are the two scan tools. Only one listed name begins with `update_`, and that is `update_cookie_solution`. The names distinguish a `pcp_service` from a `site_pcp_service`, and both forms appear among the get tools and, in the plural, among the list tools.